A treasury analyst at a payments startup is responsible only for two coins and does not want to wade through mismatches in dozens of others. A colleague across the desk, meanwhile, wants everything.

Both are served by the tres-recon-gaps skill from the TRES Finance plugin for Claude Code, because its asset filter is optional. If the analyst names assets, as in "for ETH and USDC" or "just BTC", Claude notes them, fetches the reconciliation gaps (differences between ledger and on-chain balances), and then keeps only rows whose `asset.symbol` matches the requested symbols. Filtering happens after the fetch and before display, and the match is case-insensitive, so typing "usdc" in lowercase still matches `USDC`.

If the colleague names no assets at all, Claude fetches and displays every gap.